You click `/` in the prompt box of the Claude Code VS Code extension, scan the command menu for a way to file a bug, and find none. On Claude Code v2.1.229 or later, an organization policy can explain this: turning product feedback off at the organization level hides the entry. The item that disappears is **Report a problem**. Under the same policy, typing `/bug` or `/feedback` produces a notice and no report form.